Clinical assessments take the largest share of rows in the visit table, 5-8 under category D. Laboratory tests (E) get 3-6, administrative items (A) 3-5, imaging/diagnostics (F) and efficacy (G) 2-4 each, and safety (H) 2-3. The intervention (B) takes 1-2, patient-reported outcomes or PROs (I) 1-2 if applicable, concomitant medications (C) a single continuous row, and special procedures (J), such as biospecimen collection and PK (pharmacokinetic) sampling, 0-3. These ten categories organize the Schedule of Activities in Anthropic's clinical-trial-protocol skill, in the anthropics/healthcare GitHub repository.